Claude Code agent teams change how named subagents launch. While the feature is enabled, a subagent that Claude names in the lead's session starts as a teammate. A subagent works within a single session and returns a result to its caller, whereas a teammate is a fully independent instance coordinated by the lead. Because Claude can name subagents on its own, the switch can happen during delegation the user never framed as team work. Agent teams are experimental and disabled by default.